**Self-hosted git servers skip the visibility check**

A plugin marketplace on your own GitLab or GitHub Enterprise server installs and updates its plugins in Claude Desktop on 3P even if anyone can read the repository, because nothing verifies its visibility there. Verification happens only on the public code hosts, for example `github.com`, and only for an unpinned repository (one without a full commit SHA in `ref`) whose entry has a credential. On each fetch from those hosts, automatic installation waits on a check that the repository is private, which Anthropic's pin-optional marketplaces skip.